`GET /v1/compliance/transparency_log/consistency?from={size}` is the Compliance API endpoint for consistency proofs in the Access Transparency transparency log, a beta feature. The log publishes checkpoints, which are signed statements that commit to every entry so far. This endpoint returns a proof that the latest signed checkpoint extends an earlier one that you hold. Its `from` parameter is a required integer, set to the tree size of that earlier checkpoint. A second parameter, `organization_id`, is an optional string.